**What does the Stripe plugin on the Claude marketplace actually hook into?**

It connects Claude to Stripe's MCP server. The plugin is listed in the Claude plugin marketplace on claude.com, and that connection is what enables AI-assisted development of payment integrations. With the Stripe plugin, Claude can help while you write and debug the code that takes payments through Stripe. The listing names checkout flows, subscriptions, webhooks and Connect platforms as areas where the plugin offers best-practices guidance, and it also documents two commands, `/explain-error` and `/test-cards`.